**Who answers for judgment calls**

Any decision that takes judgment remains the responsibility of a person, even in a process where Claude captures pain points in planning, AI writes tests and code, and agents watch live deployments. Human accountability for such decisions is a stated principle of the AI-native SDLC, the Claude-supported form of the software development lifecycle taught in Claude Academy's AI-native SDLC playbook.